Rules questions in a board game app go to a referee helper, which should ignore the publisher's fan forum but otherwise read what the main agent reads. The developer has been copying the main site list by hand and deleting one line.

A block list does this without the copy. In multiagent sessions of Claude Managed Agents (beta, header `managed-agents-2026-04-01`), the `blocked_domains` lists that apply to a thread add together. A helper in the `predefined_agents` list of `subagents` that sets `blocked_domains` keeps the session agent's `allowed_domains` and loses only the blocked hosts.

The session agent's `web_fetch` entry sets:

```json
"allowed_domains": ["example.com"]
```

The referee's `web_fetch` entry sets:

```json
"blocked_domains": ["forum.example.com"]
```

The referee then reaches `example.com` and its subdomains, except `forum.example.com`. A single entry takes one list or the other, never both.